An admin who wants local Claude Code sessions on a managed machine either to send model requests to the organization's LLM gateway or to be refused needs v2.1.285 or later and two entries in the managed settings file. One puts the gateway's address in `env` as `ANTHROPIC_BASE_URL`, and the other sets `allowedProviders` to `["customEndpoint"]`, shown here with an example address:

```json
{
  "env": { "ANTHROPIC_BASE_URL": "https://llm.example.com" },
  "allowedProviders": ["customEndpoint"]
}
```

The restriction isn't total: cloud sessions, voice dictation audio, version checks, and telemetry are examples of traffic that may still reach Anthropic directly.